A workspace ID determines which workspace a request uses, and Enterprise Frontier Safeguards (EFS) is turned on one workspace at a time. EFS is in beta and applies to every request to every model in a workspace where it's on. On Claude Models on Google Cloud (Anthropic managed), put the new EFS workspace's ID in the test requests that check your setup. Keep using that same ID afterward, in every later request that EFS should cover. The Default Workspace can't use EFS, so it can't stand in for the new workspace.